**Q: Which clarifying questions does Anthropic's report-builder skill consider worth asking nearly every time, and why those?**

A: The skill, part of the Small Business plugin, names two. The first is which period each run covers: calendar month, trailing 30 days, or month-to-date. The second is whether a number like "labor percent" is measured against revenue or against total costs.

These two earn a question because a wrong guess doesn't show. The result is a report that "looks right and is quietly wrong," which the skill calls worse than asking. So although report-builder otherwise tells Claude to infer what it reasonably can from the owner's description, it treats the time window and the base of such a percentage as worth asking about almost every time.